The vendor-ai-review skill in Anthropic's claude-for-legal repository treats use restrictions as one of the core terms in a vendor AI agreement. Claude is told to find out what the customer is prohibited from doing and to compare that with what the customer actually wants to use the tool for. It also watches for definitional terms that could sweep in the customer's intended uses, and the skill gives "automated decision-making" as its example of such a term.